**Short pages and new activity types in the Compliance API Activity Feed**

A page with fewer activities than the requested `limit` doesn't mean that the Compliance API Activity Feed has ended. The signal to stop paging is `has_more` being `false`. You may also see sign-ins, sign-outs, and parent-level security setting changes with a key that didn't return them earlier. These are now readable by Compliance API keys restricted to one organization, in a gradual rollout across parent organizations. Nothing changes in the activities that a parent organization's key returns.